# Worked example: from a parent code to the Below and Above tiers

Suppose a teacher using Claude for Teachers asks for tiered versions of a math lesson that names the code `2.OA`, and the Learning Commons Knowledge Graph (KG) connector is available. The `k12-lesson-differentiation` skill, which adapts lessons into below-, at- and above-proficiency tiers, prescribes this path.

**Searching.** The teacher's state was detected in the skill's Step 0, so the call carries it:

```
find_standard_statement(code="2.OA", academicSubject="Mathematics", jurisdiction="<state>")
```

Code searches match on the prefix. Since `2.OA` is a parent, the result is `2.OA` together with all `2.OA.*`. Had the lesson named a leaf like `3.NF.A.1`, only that standard would come back.

**Choosing.** A standard with children lists them in its `subStandards` array. Claude is told to pick whatever is most relevant to the teacher's request, which may be the parent or one sub-standard.

**Handling the state version.** If the KG returns a state-specific standard, its code and text are used verbatim. The CCSS fallback chain in math.md R3 is reserved for cases where the state is neither known nor inferrable, so it does not apply here.

**Grounding the outer tiers.** Using the chosen standard's identifier, `caseIdentifierUUID`, Claude makes two progression calls:

```
find_standards_progression_from_standard(caseIdentifierUUID, direction="backward")
find_standards_progression_from_standard(caseIdentifierUUID, direction="forward")
```

From the backward call comes the single primary prerequisite standard, copied verbatim, on which the Below tier rests. The forward call supplies the single primary forward standard, also verbatim, for the Above tier. Leaving out either one is, in the skill's terms, a critical failure.